A property management firm has a long Markdown handbook, and its developer wants Claude to consult only the part about deposits or repairs when a tenant's question calls for it.

A lookup tool on the Claude API suits this. The Claude Cookbook's Cost Optimization example includes a Python handler for a `read_manual` tool that returns one part of a long manual:

```python
if name == "read_manual":
    return _manual_section(args.get("section", ""))
```

The `_manual_section` function scans the `##` and `###` headings and matches the query by number, such as '6' or '5.2', or by a keyword in the title. It returns the text from that heading up to the next heading of the same or higher level. An unmatched query returns "No matching section" followed by the list of top-level headings. The developer also needs a `read_manual` definition in the `tools` list, since the example's initial 12 tools do not include it.